**Browser use tool: which models? Managed Agents?**

The Claude API's browser use tool (`browser_toolset_20260801`), which lets Claude drive a browser that your application runs, works on these models:

- Claude Opus 4.8 and later
- Sonnet 5 and later
- Haiku 5.5
- Fable and Mythos models

Managed Agents doesn't offer it. If your design assumed that you could add this tool to a Managed Agents setup, you need a different arrangement, with your own application declaring the tool in its API requests and executing the calls. Check the model as well when reusing older code: an Opus model from before Claude Opus 4.8 falls outside the supported range, as does a Sonnet model from before Sonnet 5.